Step 4b of the portfolio-rebalance-review skill (Claude for Financial Advisors) compares the performance of the current portfolio against the proposed one. It runs only when the advisor accepts the offer made at the close of Step 6, the output step, in the same session, and it is not offered again once declined. The skill's reason is that saving a draft plan under the client's name before the advisor has weighed it reads as the recommended path. The allocation Before / After comparison is separate: it is Step 4's own arithmetic, needs no saved book and is written either way.